# Matching a Claude API response to its span

Given the `request-id` header from a Claude API response, you can locate the OpenTelemetry span for that request, because request spans store the header's value in `anthropic.request.id`. The same span records the verb, such as `POST`, in `http.request.method`, and the templated endpoint path, such as `/v1/sessions/{session_id}`, in `http.route`. The HTTP status of the final response is an integer in `http.response.status_code`. Streams report the status that came with the headers, and a request that got no response has no status code attribute.